**I'm scoping a project and have shipped plenty of API integrations before. Beyond sending text and reading text back, what does Claude Platform give me to build with?**

Claude's capabilities on Claude Platform include tools, context management and structured outputs. Those three are examples, and the full set is larger. To browse all of Claude's capabilities in one place, use the Features overview:

https://platform.claude.com/docs/en/build-with-claude/overview

The quickstart suggests an order that is useful for scoping. First make a basic call, then learn the Messages API patterns (such as multi-turn conversations, system prompts and stop reasons) that every Claude integration uses, and then explore features like tools, context management and structured outputs. For the separate question of how Claude models compare by capability and cost, use the Models overview.